# Disposable containers, persistent memory: the docker-memory demo

The docker-memory demo in Anthropic's claude-quickstarts repository, at `managed-agents/self-hosted-sandboxes/docker-memory`, runs managed-agent sessions on hardware you own and gives them a memory store that lasts from one session to the next. A self-hosted environment acts as a work queue. The host polls it with the `ant` CLI, and each session it claims gets its own Docker container.

A container's life is short and follows four steps. It downloads the session's memory store to `/mnt/memory/<store-slug>`, serves the agent's tools, syncs memory edits back while the session is running, and exits. The memories themselves are held on the server, so nothing in memory depends on the container surviving, and containers can be thrown away.

The design builds on the neighboring `docker/` demo, the baseline self-hosted sandbox, and changes it in two ways. First, the container runs `EnvironmentWorker` from the Python SDK, which is the component that downloads and syncs memory. Second, the environment key, the credential the host uses to claim work, never enters a container.

The one-container-per-session rule is what keeps memories separate. A store mounts at a fixed path derived from its name, for example `/mnt/memory/user-preferences`, and the agent addresses that exact path. Two sessions sharing one filesystem would therefore read and overwrite each other's directory. Starting a fresh container gives every session a mount of its own, and that mount is clean even when an earlier session crashed.